"Add one thing at a time" is the second step in the suggested approach for the Freeform breakout, the build-your-own exercise in Anthropic's agent-sdk-workshop. It follows a minimal first run with one tool category and a short prompt. Each addition is a single item: one more tool category, one sub-agent, or one more paragraph of system prompt. After making that change in `config.py`, the participant runs the agent again before adding anything else.